# Cross-session messaging in non-interactive Claude Code sessions

Cross-session messaging lets Claude in one Claude Code session send a piece of text to another of your sessions. It requires Claude Code v2.1.224 or later on macOS and Linux (including Linux inside WSL 2), and v2.1.234 or later on native Windows.

Sessions on the same machine deliver messages to an inbox socket, which Claude Code binds for each session that has messaging enabled. On macOS, Linux and WSL 2 it is a Unix domain socket, and on native Windows it is a named pipe.

A non-interactive session started with `claude -p` gets an inbox socket just as an interactive one does. A long-running `-p` worker therefore shows up in the agent listing and can receive messages. Bare mode is the exception: Claude Code binds no socket for it, so a bare session receives nothing and is absent from the agent list.

What `-p` lacks is the approval dialog. When no `crossSessionInbound` value applies, Claude Code uses the inbound default, which compares the two sessions' permission modes and holds some messages for approval. A `-p` session can't show the dialog, so the held message waits for the `dialogExpiry` deadline, five minutes by default. If a mode or settings change allows the message before then, it is delivered. Otherwise Claude Code drops it and, when the sender is reachable, reports it as expired.

Setting `dialogExpiry` to `"never"` keeps default-held messages until the session ends. Messages held because `crossSessionInbound` is explicitly `hold` follow a different rule: they don't expire, and Claude Code delivers them when an `accept` later applies.